**Q: What's the model ID and pricing for the newest Opus? I need something for coding agents that run for hours.**

Use Claude Opus 5.6, whose model ID is `claude-opus-5-6`. Anthropic launched it on December 21, 2026, and built it for long-running agentic coding and knowledge work, which matches an agent that keeps working on a codebase over a long session.

Pricing is quoted per MTok, meaning per million tokens. Input costs $4 USD per MTok and output costs $20 USD per MTok. At those rates, a job that sends 2 million input tokens and generates 500,000 output tokens costs $8 for input plus $10 for output, or $18 in total.